Wanting shorter IAM role names for a parking-finder assistant, a developer considers trimming the hash that the storage setup inserts. In the Terraform file for Enterprise Frontier Safeguards (EFS) on Claude Platform, this line must not be changed:

```hcl
role_digest = substr(sha256("${local.external_id}/${var.bucket_name}"), 0, 20)
```

The 20 characters make the role names specific to one bucket, and they derive from `organization_id`, `user_profile_id` and `bucket_name`.

Two actions cut off Anthropic's access. One is forcing through a changed `organization_id` or `user_profile_id` after "Test setup" has passed in the Claude Console, since that replaces the roles. The other is applying the file in a directory with an older setup whose role names lack the digest, as `anthropic-efs-ingest` does; the apply would delete them. Leave such older roles as they are and contact Anthropic.